**Q: We run our treasury in Atlar. I assumed that asking Claude about our balances means exporting a snapshot and uploading it first. Is that how the Atlar integration works?**

No, the Atlar connector listed in the Claude marketplace works on live data. It lets Claude query a user's Atlar treasury data directly, and the listing's summary reads: "Query your live treasury data: accounts, balances, transactions, and forecasts—directly from Claude." The examples of data that the listing gives are bank accounts, balances, cash flows, transactions, payments, forecasts and treasury policies. Atlar, which describes itself as an AI-native treasury platform for finance teams, holds that data, and the connector is what gives Claude query access to it.